**How to turn Claude Code plugins on and off with `enabledPlugins`**

`enabledPlugins` is a settings object whose keys have the form `plugin-name@marketplace-name` and whose values are Booleans. It is unset by default and is accepted in user, project, local, and managed settings.

**1. Let Claude Code write the entry when you can.** Installing a marketplace plugin makes Claude Code create its entry from the plugin's `defaultEnabled` value. Enabling or disabling a plugin through `/plugin` or `claude plugin enable` updates the key for you. A marketplace plugin that has no entry at any scope stays off.

**2. When editing by hand, use the full name.**

```json
{
  "enabledPlugins": {
    "code-formatter@team-tools": true,
    "deployment-tools@team-tools": true,
    "experimental-features@personal": false
  }
}
```

This turns on two plugins from the `team-tools` marketplace and turns off one from `personal`.

**3. Pick the file that matches your intent.**

- `~/.claude/settings.json` (user) holds your personal plugin preferences.
- `.claude/settings.json` (project) turns plugins on for everyone in the repository. It doesn't install them, so each teammate installs them separately.
- `.claude/settings.local.json` (local) holds overrides for one machine, and it is gitignored when Claude Code saves a setting there.

**4. Opt out of a project plugin in the local file.** If the repository's project settings enable `deployment-tools@team-tools` and you don't want it, set it to `false` in `.claude/settings.local.json`. Writing `false` in your user settings won't turn it off, because project settings take precedence over user settings. A plugin that managed settings enable can't be turned off this way, since managed settings override local ones.